Shortly after Hana, a systems administrator, edited the time limit file on a Linux host, her colleagues reported that Claude Desktop SSH remote sessions no longer started Claude Code there. In `~/.claude/remote/run/*/remote-server.log`, the last line about the file contains `can't be used`.

That text means `/etc/claude-desktop-ssh/settings.json` must be fixed. The file limits how long engines run with no connection (Claude Desktop 6.6395.0 or later). Until root fixes it, remote servers on the host start no new engines. Hana checks three conditions:

* `unattendedLimitMinutes` is a whole number without quotes. `0`, a negative number, a fraction and an empty file are errors.
* Root owns the file and every folder above it, and other accounts can read but not write them, as with modes `0644` and `0755`.
* The file and its folders are on the machine's own disk or in the container's image, not on a network share.